**`served_version_id` and `latest_version_id`**

`served_version_id` names the Plugin version that claude.ai serves to members, and `latest_version_id` names the newest version. Both appear on the Plugin object in the Plugins API. The two IDs differ while the newest version is not the served one, as when a version saved in claude.ai is waiting for its content scan. Use of the Plugins API is confined to Claude Enterprise organizations and is not offered to Claude Console organizations or organizations with HIPAA readiness enabled.